`items.traces` holds a telemetry destination's settings for the traces it receives. It belongs to the `anthropic_beta_telemetry_destinations` data source of the Anthropic Terraform provider, where `items` is the list of returned destinations. The attribute nests four read-only attributes:

- `content_mode` (String): what the exported spans contain
- `enabled` (Boolean): whether the destination receives traces
- `endpoint_url` (String): the full URL that the API posts traces to
- `max_content_bytes` (Number): the most bytes of content in one exported span